A UX designer is laying out a long insurance enrollment form and must decide where people can ask for live help. The Form Completion Assistant use case in the partner-built Zoom plugin for Claude answers this under the best practice "Clear Help Triggers." The buttons in question request co-browsing, where a support agent sees the customer's form through the Zoom Cobrowse SDK and guides them in real time.

The use case advises placing help buttons strategically, in three locations:

- At the top of the form, always visible.
- At the beginning of each complex section.
- Near confusing field labels.

Its loan application example puts such a button in the form header, directly under the title:

```html
<button id="help-btn">Need Help Completing This Form?</button>
```

The designer would keep one button like it always visible at the top and add others at complex sections and confusing labels.